`otlpResourceAttributes`, a Claude Desktop managed configuration key, changed how Code sessions are named in v6.28899.2 (2026-11-19). A `service.name` set in this key began naming Code sessions in place of `claude-code-desktop`. Dashboards that filter on the old name stop matching those sessions. Cowork and Chat keep the name `cowork`.